`LegacyAPIResponse` imports and annotations, written in 0.x against `anthropic._legacy_response.LegacyAPIResponse`, are replaced by `anthropic.APIResponse` (sync) or `anthropic.AsyncAPIResponse` (async) when a project adopts the `anthropic` Python SDK 1.x. The related edits to `.parse()` and `.text` apply only to values that demonstrably come from a `.with_raw_response.` call, followed through variables, return values and fixtures. Unrelated objects that happen to have members with the same names are left alone.